`this repository has PR Steward enabled in more than one Claude workspace` is one of the comments that Claude Code's PR Steward posts when it can't start on a GitHub pull request. The repository needs to stay in a single Claude organization. Ask the Owners or Claude Ship admins to keep it in one organization and to remove it from the rest.